**EFS onboarding special cases that point to other rule sets**

Enterprise Frontier Safeguards (EFS) onboarding on Claude Models on Google Cloud (Google managed) has a standard path for a new end customer who uses the platform's product and bucket. Two special cases send the platform to separate rules. For an end customer who in turn serves Claude to customers of their own, it follows the customer eligibility rules. For a product whose users can't prompt the model, it follows the rules for those products. EFS is in beta, known as Preview on Google Cloud.